`client.beta.organization.spend_limits.effective.list` is the Python SDK method that returns effective spend limits, meaning the caps that apply to Claude Enterprise members. Its `user_ids` argument takes several members at once, so the Spend Limits API can be queried in batches. On rows whose `scope.type` is `"user"`, read `scope.user_id`, the cap in `amount`, and `period_to_date_spend`.

```python
client = anthropic.Anthropic()

effective_limits = client.beta.organization.spend_limits.effective.list(
    user_ids=["user_01AbCdEfGh", "user_01JkLmNoPq"], limit=100
)

for effective_limit in effective_limits:
    scope = effective_limit.scope
    if scope.type == "user":
        amount = effective_limit.amount or "unlimited"
        print(f"{scope.user_id}: {effective_limit.period_to_date_spend} of {amount}")
```